**Q: `srt claude` started with no errors, so my sandbox settings must have loaded. Yes?**

A clean start doesn't prove that. When `~/.srt-settings.json` is absent and you haven't passed `--settings`, the sandbox runtime (`@anthropic-ai/sandbox-runtime`, a beta research preview) launches anyway with its defaults. In that state it blocks network access and limits writes to built-in runtime paths such as `/tmp/claude`, `~/.npm/_logs`, and `~/.claude/debug`, so the project directory and domains you meant to allow for Claude Code aren't granted. Check that your file is really at `~/.srt-settings.json`, or pass it with `--settings`, since the runtime refuses to start if that file doesn't exist.